`/review-fi-portfolio`, a command in the LSEG Financial Analytics Plugin from Anthropic's anthropics/financial-services repository, ends with a report in five parts: portfolio summary metrics, composition breakdowns, the cashflow waterfall, a scenario P&L (profit and loss) table with risk contributors, and curve exposure. On format, the command instructs Claude: "Lead with the portfolio summary metrics, then detail composition, cashflows, and risk analysis in sections."